**Q: A coworker typed Claude's name in our Slack channel and a reply showed up underneath. What's that feature called, and is it a separate bot we'd have to build ourselves?**

That's Claude Tag: Claude working as a teammate inside Slack. A person mentions Claude in a channel, and Claude posts its answer in the thread. You set Claude Tag up with a Slack workspace or Enterprise Grid, and connecting a workspace is done in claude.ai. If you later want your own code to change or audit how Claude is configured across channels and workspaces, that job belongs to the Claude Tag API, which is in beta and offered only to Claude Enterprise organizations.